"click the blue Submit button in the bottom-right of the form" is Anthropic's example of a prompt with positional context, meaning one that says where the target sits. Such prompts, along with smaller steps for complex interactions and more description of the page layout, are suggested when the instruction is ambiguous, look-alike elements surround the target, or the interface is too complex for one instruction. Those are the likely reasons a Claude 4.6 family or Opus 4.7 model clicks the wrong element entirely, according to Anthropic's computer use best-practices guide dated May 13, 2026.